`null` in `stop_details` is the guaranteed value for every Claude Managed Agents (beta) turn that wasn't refused. The field sits on the `session.status_idle` event, and a refusal means that a safety classifier stopped the turn. The guarantee runs one way only: a refused turn can have `stop_details` set to `null` as well. An empty `stop_details` therefore fits both outcomes and doesn't clear the turn. When it is `null`, the handler goes on to read `stop_reason.type` and treats `"refusal"` there as a refused turn.